**Choosing a check level from the environment argument**

Adapting a Claude Code plugin command to its environment can start with two steps. A file reference, `@${CLAUDE_PLUGIN_ROOT}/config/$1-checks.json`, loads the plugin's configuration named after the first argument, and an inline bash line yields `FULL` when that argument is `prod` and `BASIC` when it is not:

```markdown
!`echo "$1" | grep -E "^prod$" && echo "FULL" || echo "BASIC"`
```

With `argument-hint: [environment]` and `allowed-tools: Bash(*), Read` in its frontmatter, the command doing this is `commands/run-checks.md`. The plugin-dev plugin's command-development skill in anthropics/claude-plugins-official calls it the "Environment-Aware Command".